**Is having the optimizer write down prediction intervals actually useful in a Claude cost search, or is it ceremony?**

There is a measured case where it paid off. The practice is to have the optimizer give an 80% interval on score and cost for each tested configuration (a cell), and to register falsifiers, which are outcomes named in advance that would show a lever is dead. In one search, both round-2 cells landed just below the optimizer's intervals. It acknowledged the miss and re-centered. The falsifier it registered for round 3 was then what cleanly caught that the prompt lever delivered no win. Every round becomes a correction of the optimizer's own predictions in this way.